`CLAUDE_CODE_OTEL_HEADERS_HELPER_DEBOUNCE_MS` is an environment variable that changes how often Claude Code reruns the `otelHeadersHelper` script. That script generates the headers for OpenTelemetry export, and Claude Code runs it again periodically to refresh tokens. Without the variable, the interval is 29 minutes. Headers from the helper apply only to the `http/protobuf` and `http/json` protocols; `grpc` uses only static headers variables.